Creatinine clearance calculated by the Cockcroft-Gault equation accompanies a comprehensive metabolic panel, and a complete blood count with differential is drawn without a fasting requirement. Results are compared against the local lab's normal ranges. Alongside disease-specific labs, a protocol adds urinalysis and coagulation testing (PT/INR and aPTT) only where they are relevant. This is the laboratory plan for Section 8.2 that the clinical-trial-protocol skill, part of Anthropic's life-sciences GitHub repository, has Claude write into a clinical protocol.